**Granting token reports and cost reports separately on Google Cloud**

An identity that can read Claude token counts on Google Cloud can't necessarily read cost, because two different IAM permissions guard the two reports. On Claude Models on Google Cloud (Anthropic managed), a job pulling both from the beta Usage and Cost Analytics API signs in with Google Cloud credentials rather than an Admin API key and sends requests to the organization-level base URL. It needs `costAnalytics.list` for `/cost` and `usageAnalytics.list` for `/usage`.